**How the Claude API represents one configured rate limit value**

A configured rate limit needs two pieces of information: which limiter it concerns and what number that limiter is set to. In the Claude API's beta organization reference, the first is carried by a string field called `type`, which holds the limiter type. The second is carried by a numeric field called `value`, defined as "The configured limit value for this limiter type." The object made of these two fields, `type: string` and `value: number`, is named `BetaOrganizationRateLimitValue`.